# How to Read and Fix the Connector Check in `legal-clinic`

The `legal-clinic` plugin from Anthropic's claude-for-legal repository can work with Clio, a case management system, and with document storage in Google Drive, SharePoint or Box. The connector check is the last of three steps in Part 0 of its setup skill, `cold-start-interview`. Part 0 runs before anything else, and its earlier steps are the supervising-attorney role check and the ethical preconditions.

**Step 1: Learn the two terms.** A connector listed in `.mcp.json` is *available*. A connector that actually responds is *connected*. The skill tells Claude never to report ✓ from configuration alone.

**Step 2: Read the report.** Findings take this form:

```
✓ [Integration] — connected (tested)
⚪ [Integration] — configured but not verified. Open your MCP settings to confirm.
✗ [Integration] — not found. [Feature] will fall back to [manual alternative]. [How to connect.]
```

A ✓ requires a successful response from a simple MCP tool call, such as a list or a search. A ⚪ is used when Claude has no way to test, and it comes with a one-line how-to.

**Step 3: Connect what is missing.** The skill's example covers Box. In Claude Cowork, go to Settings → Connectors → Add → Box → sign in. In Claude Code, add the Box MCP to the config or use `/mcp`. Without Box, documents are pasted by hand; with it, document pulls are automatic.

**Step 4: Decide whether a connector is needed.** None is required. Intake, draft, client letter, research-start, deadlines, semester handoff and supervisor review all work with local file access alone, and features that lack a connector fall back to manual alternatives.

Part 0 answers are written to the plugin config under `## Who's using this` and `## Available integrations`.